**Code review: an "add plugin" script that deletes plugins**

The Python script under review was meant to add one plugin to a Claude Tag Bundle, which loads plugins into Claude's Slack sessions. It calls the Claude Tag API (beta, Claude Enterprise organizations only).

```python
import anthropic

client = anthropic.Anthropic()

client.beta.organization.claude_tag.bundles.plugins.update(
    "capp_011CZkZjLP1cWxj5EtMmdgbq",
    plugin_ids=["plugin_01Mr2wP7sU3aJ8vX5cY6nS9t"],
)
```

**Blocking: `update` replaces, it doesn't append.** After this call succeeds, the Bundle holds exactly one plugin. Every ID missing from `plugin_ids` is removed, and an empty list would strip all of them.

**Blocking: the damage may not be reversible.** Some removed plugins can't be re-added through the API, for example one that is limited to a group of members. An organization with restricted changes might not be able to add any plugin back.

The fix is to build the request from the Bundle's current list:

```python
bundle_id = "capp_011CZkZjLP1cWxj5EtMmdgbq"
fresh = client.beta.organization.claude_tag.bundles.plugins.retrieve(bundle_id)

result = client.beta.organization.claude_tag.bundles.plugins.update(
    bundle_id,
    plugin_ids=[*fresh.plugin_ids, "plugin_01Mr2wP7sU3aJ8vX5cY6nS9t"],
)
print(result.plugin_ids)
```

**Keep the read next to the write.** If someone adds a plugin in claude.ai after `retrieve` returns, the update drops that plugin as well, since it isn't in the list being sent. A list cached earlier in the pipeline leaves a wider gap for that to happen.

**No filtering is needed.** The `plugin_ids` array in the `bundle_plugins` response may include entries that don't load, such as deleted plugins. The API allows sending those back, so the script can pass them through unchanged.